**`file_utils` helpers in the Claude Cookbook Skills notebook**

`file_utils` is the Python helper module that belongs to the October 2025 Claude Cookbook notebook "Introduction to Claude Skills", and it downloads files generated by a skill (beta). `extract_file_ids(response)` gets the file IDs from a response. `download_all_files(client, response, output_dir=..., prefix=...)` saves the files and returns results carrying `success`, `output_path` and `size`. `print_download_summary(results)` reports what was downloaded. In the code, `client` is an `Anthropic` client, `pptx_response` is the response to a Skills request, and `OUTPUT_DIR` is the target folder.

```python
from file_utils import download_all_files, extract_file_ids, print_download_summary

file_ids = extract_file_ids(pptx_response)
if file_ids:
    results = download_all_files(
        client, pptx_response, output_dir=str(OUTPUT_DIR), prefix="q3_review_"
    )
    print_download_summary(results)
```